Blank cells fill the "reason" column of a public library's acquisitions log. The agent searches the catalogue export freely and needs a librarian's go-ahead before writing order files, and the developer suspects that the events are arriving truncated.

They are complete. Those two rules are the Claude Managed Agents permission policies `always_allow` and `always_ask`, and under either one the `evaluation` object on a tool-use event holds only the policy type:

```json
{ "name": "grep", "evaluated_permission": "allow", "evaluation": { "type": "always_allow" } }
{ "name": "write", "evaluated_permission": "ask", "evaluation": { "type": "always_ask" } }
```

In the first fragment the call ran; in the second it is paused for approval, which the client gives with a `user.tool_confirmation` event. A nested verdict and a `reason_code` belong to the `auto` form, where the server evaluates each call. For these tools the log can show the policy name as the explanation.